**`requestState` as a security concern**

`requestState` is an opaque string that a Model Context Protocol (MCP) server may place in an `InputRequiredResult`, its request for more input, and that the client echoes back when retrying. It belongs to the Multi Round-Trip Requests (MRTR) pattern in specification version 2026-07-28. Because the value travels through the client, a malicious or compromised client could attempt to modify it in order to alter server behavior, bypass authorization checks, or corrupt server logic. Servers therefore MUST validate request state.